**Q: I'm new to all this and want Claude to use my 1Password logins. I already have the 1Password extension in my browser. Is that enough?**

The extension is one of six things you need. 1Password for Claude, in beta for paid Claude plans (Pro, Max, Ultra, Team, Enterprise), requires:

- A Mac
- Claude Desktop
- Claude in Chrome
- A 1Password account on an individual, family or business plan
- The 1Password desktop app
- The 1Password browser extension

Both 1Password pieces are required, so install the desktop app alongside the extension you have. If your Claude account is on a Team or Enterprise plan, there is one more step that isn't an install: an Owner must enable the integration for your organization.